**When user profile responses do not match the Go SDK's types**

A user profile response in a format that the types of Anthropic Go SDK 2.19.0 did not describe could come from an older beta value on the request. In that 2026-12-07 release, the beta types had the fields of the generally available resource plus `policy_attestations`. Two values brought back an earlier format instead: `user-profiles-2026-08-18` and `user-profiles-2026-09-04`.